`getCallHistory` and `getCallElement`, the two service functions in the Zoom plugin's Phone API Service Pattern example (Anthropic's knowledge-work-plugins repository), handle authentication and failures the same way. Each passes the OAuth access token as a bearer token in the `Authorization` header, and each throws an error containing the HTTP status when `res.ok` is false. Only the prefix of the error message differs.

```javascript
headers: { Authorization: `Bearer ${accessToken}` },

// in getCallHistory
if (!res.ok) throw new Error(`call_history failed: ${res.status}`);

// in getCallElement
if (!res.ok) throw new Error(`call_element failed: ${res.status}`);
```